**`stop_reason: budget_reached` on Claude Managed Agents means the session is dead and I start over in a new one, right?**

No, nothing needs rebuilding. A session that reaches its budget (the spend cap set at creation) is paused, not terminated. Its status becomes `idle`, and `stop_reason: budget_reached` tells you why it stopped working. The conversation history and the sandbox are both preserved.

To continue, either change the budget to an amount strictly greater than the session's consumed list cost (its usage priced at public list rates) or remove the budget. The paused work then resumes automatically. Removal is permanent for that session, since a removed budget can't be added back. The irreversible status is `terminated`, and a budget pause doesn't put the session there.